To save an afternoon, a developer at a wedding-planning startup copies a friend's Amazon Bedrock setup notes. His own company, however, uses Claude Platform on AWS, and the notes never mention a workspace.

The notes describe another product. Claude Platform on AWS is documented separately from Claude in Amazon Bedrock and has its own SDK client, `AnthropicAWS`. Setting it up involves five topics:

- SigV4 auth
- credential precedence, the order in which credentials are chosen
- short-term API keys
- a `workspace_id`
- region requirements

All five, together with the client for each SDK language, are covered at `https://platform.claude.com/docs/en/build-with-claude/claude-platform-on-aws.md`. He discards the borrowed notes and follows that page. Because his laptop holds several sets of AWS credentials, he reads the precedence order first to learn which set the client will use.